**The `<planning>` block in synthetic test generation**

The `<planning>` block is the reasoning that Claude writes before producing test values in the Claude Cookbook recipe "Generate synthetic test data for your prompt template" (published August 16, 2024). A prompt template contains double-brace variables such as `{{thing1}}`, and for each one the plan considers who would supply it in production and what a realistic value looks like. The recipe's Python notebook calls the Claude API with `claude-sonnet-5-5` and extracts the block from `result`, the model's output text:

```python
planning_match = re.search(r"<planning>(.*?)</planning>", result, re.DOTALL)
```